The choose-zoom-approach skill, included in the partner-built Zoom plugin for Claude, recommends RTMS (`rtms`) as the Zoom surface for real-time media extraction or meeting bots. The Meeting SDK (`meeting-sdk`) is added to RTMS only when needed, not in every case. This fits the skill's principle of layering in only the supporting pieces that are actually required.